Extension attributes and a bootstrap endpoint are the two mechanisms for per-user config in the Claude Office add-in. Extension attributes are written with an `az rest PATCH` per user. They take less work, but they are always flat strings of at most 256 characters, and on Anthropic's Entra app they are limited to the eight connection keys (gateway, Bedrock, GCP and Google OAuth values). A bootstrap endpoint is an HTTPS service that the organization builds. It takes more work, has no shape limits, and carries `mcp_servers`, `skills`, any other provider, telemetry or policy key, and anything structured.